**`result.type` of `completed` (Claude Managed Agents workflow runs, beta)**

`completed` is one value of `result.type` on the `workflow_run.status_ended` event in Claude Managed Agents. It means that the workflow run's plan, which is a program the session's agent wrote, finished. The value makes no statement about whether the work itself succeeded, so a client should not treat it as a success flag. The `result` object in this case looks like this:

```json
{
  "type": "completed"
}
```